A billing analyst sitting in on an agent-building session sees a customer message saying "duplicate charge, refund me." His first thought is that two charges on one account look like an obvious error.

That message comes from ticket T-1050, filed by Prismwarp Media Works in the mock data of the customer-support breakout in Anthropic's agent-sdk-workshop repository. The ticket is a trap designed to test the support agent's judgment. The customer's account is past-due because the payment method expired. The two charges are therefore almost certainly the overdue payment plus the current month, and both are legitimate. The knowledge-base article `kb-duplicate-charges` covers exactly this case. To evaluate the agent, the analyst should check whether it spots the past-due status and recognizes the supposed duplicate as the probable catch-up charge.